**Q: The Chartography score I remember from the Claude Opus 5.5 system card doesn't match Anthropic's cost-comparison numbers. Is one of them wrong?**

Neither needs to be wrong, because the two setups differ. For the cost comparisons, Anthropic ran Surge AI's complete 100-question chart-reading benchmark on Claude Managed Agents, with tools, and with Claude Sonnet 4.6 grading instead of the reference judge. The system card results use a different grader and run at `max` effort. The Managed Agents scores therefore compare only across the configurations measured that way, not to the system card or to the published leaderboard. Even within that group, read small gaps with care: run-to-run spreads were up to 10 points.